**Does Claude Code ignore the `us.anthropic.` prefix when it checks my model allowlist?**

*I assumed it normalized Bedrock IDs before comparing them to `availableModels`.*

It doesn't. Provider-specific prefixes such as `us.anthropic.` stay on the ID during matching. Claude Code's `availableModels` allowlist matches three kinds of entries: a model alias such as `opus`, a version prefix such as `claude-opus-4-8`, or the full provider-form model ID.

To allow one specific model, either list its full provider-form ID or map it through `modelOverrides`, the setting that ties Anthropic model IDs to provider strings. For a pinned model, list the value you set in its `ANTHROPIC_DEFAULT_*_MODEL` variable, for example `us.anthropic.claude-opus-4-8`.

The `[1m]` context suffix is handled differently: Claude Code strips it from both the allowlist entry and the requested model before matching.